**Checking whether a tool can receive Claude traces**

The test for whether an OpenTelemetry tool can receive trace data from the Claude Platform is whether it accepts a standard OTLP endpoint. If it does, Anthropic says that Claude traces work with it. This applies to the OpenTelemetry traces from Claude Managed Agents, the Messages API, and Anthropic SDKs, which Anthropic introduced as a public beta on October 14, 2026.